"If you adapt this lesson" is the last section of a science plan from Anthropic's `k12-lesson-plan-creation` skill, placed after the exit ticket. It names the 2–3 parts the lesson depends on. Each part is named as the part itself, in a noun phrase, and comes with a brief reason grounded in three-dimensional learning (practice, core idea and crosscutting concept). The lesson's central representation, whether a model, diagram or data display, is among them, with a one-sentence reason.